# One incident with claude-tag-oncall, from first contact to write-up

This timeline follows an outage through a Slack incident channel, a short-lived channel opened for one incident, using the claude-tag-oncall plugin for @Claude.

**First contact.** The skill `incident-init` needs no prompt. It runs by itself the first time Claude meets an incident or alerts channel, whether by invitation, by a first @-mention or because the channel was just created. It loads the existing oncall memory, the shared notes about each team's oncall. Saying "@Claude load the oncall setup here" also triggers it.

**Investigation.** Anywhere in the channel, a responder types one short sentence such as "@Claude investigate why the site is down". The `incident-investigate` skill expands a prompt of this size and does not expect a detailed brief. Pasting an alert, monitor or dashboard link and asking what's going on works as well.

**A late arrival.** When someone joins partway through, or a stakeholder wants to know where things stand, the plugin's README suggests "@Claude sitrep", which runs `incident-sitrep` and posts a situation report. "@Claude where are we?" and "@Claude catch me up" reach the same skill while the incident is live. Asking for a report "every hour until resolved" hands it the cadence, so the person running the incident doesn't have to keep it.

**An action.** A responder writes "@Claude roll it back". `incident-investigate` restates the action and waits for that person's confirmation.

**Mitigation.** Once the incident is mitigated, "@Claude write up this incident" or "@Claude write the postmortem" in the incident channel runs `incident-postmortem`.

**Rotation change.** The `oncall-handoff` skill usually runs on a schedule when the rotation changes, and "@Claude run the handoff" runs it by hand.